To look back at how they work with Claude each month, a web user with the new Settings layout opens Settings, goes to Wellbeing, and then chooses Reflect. The feature found at the end of that path is Claude's monthly recap. When Anthropic gave this location in its changelog, it added that the rollout was in progress, so not every account would necessarily show the recap yet.